`id-token: write` is the workflow permission that lets Claude Code Action fetch a GitHub OIDC token, and a workflow using Workload Identity Federation must grant it. The action's default GitHub App authentication path needs the same permission already. In the example job from the action's setup guide, it appears next to three other write permissions:

```yaml
permissions:
  contents: write
  pull-requests: write
  issues: write
  id-token: write # required: used to fetch the GitHub OIDC token
```